**The exception class in a Claude cost search**

The exception class covers Claude workloads that are input-heavy, single-shot and effort-flat, meaning the effort setting makes little difference. For these workloads per-token price dominates. An eval-driven cost search still begins its staircase walk through the model × effort grid at the usual cell, the highest cost-plausible new-generation tier at low effort. Expect the walk to step down through the tiers quickly, and budget eval repeats for the bottom rows of the grid.